**Q: All our cloud infrastructure sits outside the US, key management included. Do we need to create a US-hosted key just to use CMEK with Claude Platform?**

A US location isn't required. With customer-managed encryption keys (CMEK), your key can be outside the US, and the price is some extra latency.

On both Claude Platform and Claude Enterprise, Anthropic processes every encryption operation in US regions, wherever your key is located. Each time Anthropic wraps (encrypts) or unwraps a data key, one of the keys that encrypt your stored data, it makes a round trip to your key management service. Keeping the key alongside your existing infrastructure works, as long as you accept that added delay.